**Q: Claude just posted "I hit an authentication error and couldn't finish this turn" in our channel. That means the key for one of our connected services expired, right?**

No, that message points somewhere else. In Claude Tag, Claude posts "I hit an authentication error and couldn't finish this turn" when its own request fails an authentication check. A failing credential on a connected service looks different: it surfaces as a tool error inside Claude's reply. So the quoted message isn't a sign that a service credential needs replacing. The Troubleshoot Claude Tag setup page has an entry titled with that exact message, and that entry is the place to go next.